# How Teammates Communicate in Claude Code Agent Teams

An agent team is a group of Claude Code instances working together: one session, the lead, coordinates, and the others, called teammates, work independently. The feature is experimental and off by default. Setting `CLAUDE_CODE_EXPERIMENTAL_AGENT_TEAMS=1` in settings.json or the environment turns it on.

**Names are the addresses.** Every teammate receives a name from the lead at the moment it is spawned, and any teammate can use that name to message any other. If you expect to refer to teammates in later prompts, choose the names yourself by telling the lead what to call each one in the spawn instruction:

```text
Spawn three teammates. Call them frontend, backend, and tests.
```

**Each message has one recipient.** A message is addressed to one specific teammate by name. A lead that wants `frontend`, `backend`, and `tests` all to hear about an interface change sends three messages, one per recipient. Once a teammate sends a message, delivery to the recipient is automatic.

**Auto mode adds a check before delivery.** When the permission mode is auto mode, a classifier examines messages sent with the `SendMessage` tool before Claude Code hands them over. The review covers structured protocol messages too, such as a shutdown request. A message that the classifier blocks never reaches its recipient. Some messages skip this review, so find out which ones do before you depend on it as a safeguard.

**The task list is a second channel.** Alongside direct messages, a team has a shared task list. Agents that have the Task tools can look at it to see the status of each task and can claim work that is still available. The condition matters: seeing status and claiming tasks depend on having those tools.